Having wired three tools into his Python notebook, a nursing student named Kofi wants one test sentence that exercises all of them with Claude on Amazon Bedrock. Simple prompts like "what time is it" only touch one function.

The Claude Academy course "Claude with Amazon Bedrock" tests its reminder project with this request: "Set a reminder to go to the doctor. The appointment is in 100 days". It triggers three tool calls, meaning functions that Claude asks the application to run, in this order:

1. `get_current_datetime` gets today's date.
2. `add_duration_to_datetime` adds 100 days to that date.
3. `set_reminder` creates the reminder.

In the course's run, the output showed "Go to the doctor appointment" for 2025-07-12T00:00:00. The provided `set_reminder` only prints, so Kofi looks for the result in the notebook output.